**Does each admin-side API in Claude Enterprise have its own type of credential? I count several APIs and dread the setup.**

No. A Claude Enterprise organization, meaning one that you manage on claude.ai, uses one kind of credential for this work: the Enterprise Admin API key. The Admin API, which manages things such as members and invites, takes it. The Compliance API, which serves activity records, takes it too, and so does every other API listed on the Enterprise Admin API key scopes page.

What a given key can reach depends on the scopes selected for it, so two Enterprise Admin API keys may open different endpoints. None of them can call Claude. To send a message, you need a Developer API key, the kind used with APIs such as Messages.